To see at a glance how many tasks an agent solved with a given tool, how long tasks took and how heavily the agent called the tool, read the top of the report that the Claude Cookbook "Tool evaluation" notebook (September 10, 2025) prints. Its Python `run_evaluation` function computes four headline figures from the per-task results:

```python
correct = sum(r["score"] for r in results)
accuracy = (correct / len(results)) * 100
average_duration_s = sum(r["total_duration"] for r in results) / len(results)
average_tool_calls = sum(r["num_tool_calls"] for r in results) / len(results)
total_tool_calls = sum(r["num_tool_calls"] for r in results)
```

They appear under the Summary heading of the Evaluation Report as Accuracy, Average Task Duration, Average Tool Calls per Task and Total Tool Calls.